`listen_addr`, `tunnel_domain`, `tls` and `routes` are the four top-level keys of `config/mcp-proxy.yaml`, the proxy config in the MCP tunnels quickstart on Claude Platform (research preview). The whole file, with `${TUNNEL_DOMAIN}` standing for the tunnel's domain, is:

```yaml
listen_addr: ":8080"
tunnel_domain: ${TUNNEL_DOMAIN}
tls:
  cert_file: /data/tls.crt
  key_file: /data/tls.key
routes:
  echo: http://hello-mcp:9000
```

Docker Compose mounts it read-only into the `mcp-proxy` container, where it is found at `/etc/mcp-gateway/config.yaml`.